Counting how often your middleware runs in the Anthropic PHP SDK gives the number of HTTP attempts, not the number of method calls, because the SDK's retry loop surrounds the code you register around requests. A retried request therefore passes through it again. Those repeated runs do not get fresh settings. All retries of the request and all middleware in the chain share one object, so read from it but never change it. That object is the request's `Anthropic\RequestOptions`.